**Unlisted limits on workflows**

Unlisted limits are caps that the Claude Managed Agents server (beta) applies to workflows, the programs agents write to run many agents, beyond the published ones. Their effect turns on timing. A workflow already over such a limit when the agent starts it is refused, so a `workflow_run.error` arrives and no run exists. A run that crosses one partway through also produces a `workflow_run.error`, after which it can end with `unknown_error`.